Hana runs communications for a small museum. She needs slides for a donor evening, a chart to understand attendance, and the freedom to change wording herself at the last minute.

Anthropic's product overview names three kinds of output from Claude. The first is finished, editable work: polished files ready for the user's review. The second is Artifacts, which are shareable, on-brand designs, slides and documents. Hana can edit an Artifact herself or tell Claude what to change. The third is interactive visuals, meaning charts, diagrams and other interactive visuals built right in the conversation.

For the donor evening she can ask for the slides as an Artifact, adjust them directly and share them. For attendance she can have the chart built in the same conversation.